An unquoted variable in a Claude Code hook script, such as `echo $file_path` or `cd $CLAUDE_PROJECT_DIR`, is an injection risk. The fix is to wrap each variable in double quotes, writing `echo "$file_path"` and `cd "$CLAUDE_PROJECT_DIR"` instead, where `$CLAUDE_PROJECT_DIR` is the project root path. This rule to quote all variables in hooks (event-driven automation scripts) comes from the hook-development skill in the plugin-dev plugin, published in anthropics/claude-plugins-official.